A product designer added an extra server tool that only hands image bytes to her in-chat catalog widget, and she does not want Claude to see it among the tools it can choose. The payload-budgeting reference of the `build-mcp-app` skill, in the mcp-server-dev plugin of anthropics/claude-plugins-official, gives the setting. A helper tool that serves heavy assets, such as geometry or image bytes, to an MCP app widget should be marked with `_meta.ui.visibility: ["app"]`. With that mark, the tool does not appear in Claude's tool list. The widget still calls it after mounting through `app.callServerTool`, as in the reference's example:

```js
const topo = await app.callServerTool({ name: "get-topojson", arguments: { level } });
```